**Trust boundaries in Claude Code 2.1.284**

Several changes in version 2.1.284 of Claude Code, Anthropic's agentic coding tool, turn on location or origin: where a file sits, where text came from, or how a command arrived.

The first boundary is the set of working directories. Auto mode, one of Claude Code's permission modes, prompts before a read outside them. The release gave that prompt a new answer, "Yes, but ask again next time", which allows the one read and leaves the prompt in place for later ones.

Workspace trust is a second boundary. Earlier, `claude remote-control` exited in a folder that had not yet been trusted. After the change it asks for workspace trust on the terminal.

Stored text forms a third. When auto-memory loads, invisible characters and tags that imitate Claude Code's own markup are neutralized in `MEMORY.md` and in recalled memory notes before they reach Claude.

A command's route matters too. `/recap` was changed to decline with a short notice when it is relayed from a chat thread, including the user's own, or when it comes from a routine or webhook. It runs as before when typed in the terminal, the Claude apps, Remote Control, `-p` or an SDK host.

The last boundary is the network. Artifact publishing began to refuse a file on a network share, meaning a `\\host\share` path or a `/net` automount. The exception is a file on a mapped network drive added with `--add-dir`.